**How do I declare a date or number type for an MCP prompt argument? I've been using JSON Schema for my tools and figured prompts work the same way.**

They don't. Model Context Protocol tools have schema-defined inputs, but prompt arguments have no types at all, and every value is sent as a string. The place to state the format you expect is the argument's `description`:

```json
[
  {
    "name": "departureDate",
    "description": "First day of the trip, as YYYY-MM-DD",
    "required": true
  },
  {
    "name": "interests",
    "description": "Comma-separated list of interests"
  }
]
```

The first description spells out a date layout, and the second explains how to express a list inside one string. Numeric arguments such as a budget or a traveler count also arrive as strings.